`tunnel_certificate_added` and `tunnel_certificate_revoked` are Compliance API activities that mark a certificate authority (CA) being added to or revoked from a Claude Enterprise MCP tunnel. `tunnel_token_minted` and `tunnel_token_revoked` mark the creation or revocation of a token of either kind, connect or setup. `tunnel_archived` marks an archived tunnel. An organization that uses the Compliance API should alert on all five, and should still check the tunnel's CAs after setup and on a schedule, because alerts aren't sufficient by themselves.